**Q: Which data vendors can Claude for Financial Services connect to?**

The README of the anthropics/financial-services repository lists MCP data connectors from these providers: Daloopa, Morningstar, S&P Global, FactSet, Moody's, MT Newswires, Aiera, LSEG, PitchBook, Chronograph, Egnyte and Box.

Each connector is an MCP (Model Context Protocol) server that wires Claude to a data source such as a terminal, research platform or document store. The connectors are centralized in the core financial-analysis plugin and shared across the other plugins. Check your entitlements before relying on one, because MCP access may require a subscription or API key from the provider.